Refining a Claude plugin means using it on real work and adjusting as problems appear. If a skill in the plugin runs and something is off, such as a missing step, criteria that need adjusting or an output format that isn't right, the user tells Claude. Claude can update the plugin, and the user then saves it again. Looking through the plugin's files after Claude builds them can also help spot gaps early.